`agent.message` is the Claude Managed Agents session event that carries the agent's output. In the PHP SDK (beta namespace), `$event->content` on such an event is an array of blocks, not a string. Each block has a `type`, and blocks whose type is `text` hold their words in `$block->text`.

```php
foreach ($stream as $event) {
    match ($event->type) {
        'agent.message' => array_walk(
            $event->content,
            static fn($block) => $block->type === 'text' ? print($block->text) : null,
        ),
        default => null,
    };
}
```